**I was handed a Compliance Access Key with only `read:compliance_org_data`. Can it run the whole daily Security posture check?**

Only half of it. The check compares two Compliance API sources, and each has its own scope:

| Source | Scope |
| --- | --- |
| Security posture endpoint | `read:compliance_org_data` |
| Activity Feed | `read:compliance_activities` |
| Both | `read:org_audit` |

Your key has the scope for the endpoint's current results but not the one for the Activity Feed. Ask for `read:compliance_activities` as well, or for `read:org_audit`, which serves both sources alone. Whichever scopes you end up with, the Compliance Access Key must cover the organization that you are checking.